**A teammate says `computer_20251124` is dead everywhere for the 5.2 models. True?**

Nearly, with one exception. Amazon Bedrock still accepts the earlier computer use tool for both Claude Fable 5.2 and Claude Mythos 5.2. With the InvokeModel API there, send `computer-use-2025-11-24` in the `anthropic_beta` array of the request body. On every other platform, a `tools` entry of type `computer_20251124` gets a 400 error from these two models.

Outside Amazon Bedrock, declare the `computer_toolset_20260801` toolset instead. Drop the beta header and send the entry with no `name` and no display dimensions. Swapping the declaration is only part of the job: your agent loop, the code that handles the model's computer use calls, also needs updating for the toolset.